**The `thinking` field and per-message effort errors**

The `thinking` field (`Thinking` in the C# and Go SDKs) can block a per-message effort change, a Claude API beta. These combinations return a 400 error saying that effort cannot change when thinking is disabled:

| Model | Setting |
| --- | --- |
| Claude Opus 5 | `thinking: {"type": "disabled"}` |
| Claude Haiku 5.5 | `thinking: {"type": "disabled"}` |
| Claude Sonnet 5.5 | `thinking: {"type": "between_tools"}` |

Two fixes let effort vary: leave the field out, or send `thinking: {"type": "adaptive"}`.